Service accounts, federation issuers and federation rules form a group of Anthropic Admin API endpoints where API keys are rejected. Calls to them must be authenticated with an OAuth token that has the `org:admin` scope, which the SDK and the `ant` CLI read from `ANTHROPIC_AUTH_TOKEN`. The same requirement covers any request that creates, changes or deletes a telemetry destination.